**My MacBook has no Page Up, Page Down, Home or End keys. Am I stuck with the trackpad in Claude Code fullscreen?**

No. Claude Code's fullscreen rendering (a research preview) uses those keys for scrolling, and keyboards that lack them, MacBook keyboards included, produce them when you hold `Fn` and press an arrow:

- `Fn+↑` sends `PgUp`, which scrolls up half a screen.
- `Fn+↓` sends `PgDn`, which scrolls down half a screen.
- `Fn+←` sends `Home`.
- `Fn+→` sends `End`.

One combination fails: on macOS, `Ctrl+Fn+→` never arrives at Claude Code, so it can't stand in for `Ctrl+End`, the jump to the latest message. Use the `Jump to bottom` button for that.